A school district's technology lead, Helen, has just finished training staff on the current way they use Claude under the district's Team plan. She would rather not have the interface change in the middle of the term, and she asks whether anything will switch on without her action.

Something will. Unified Claude, which merges chat and Claude Cowork into one conversation, is controlled by the setting "Chat and Cowork unified" in Organization settings > Capabilities. On Team plans that setting turns on by default on December 1, 2026. The exception is when an admin selects "Keep disabled" before that date. To hold the current arrangement, Helen or another admin needs to select "Keep disabled" ahead of December 1, 2026. If no admin does, members will begin starting conversations as a chat without choosing between chat and Claude Cowork.